On a hotel group's staff portal, employees type questions to an assistant built on Claude. The developer has been gluing the persona, the house rules and the employee's text into one undivided paragraph, and she wants a tidier layout.

The AcmeBot example, Anthropic's sample of role prompting for an enterprise chatbot, shows one arrangement. The role itself lives in the system prompt. The user turn opens with the end user's question wrapped in XML tags, and the rules for interaction and scenario guidelines follow it:

```text
Here is the user query for you to respond to:
<user_query>
{{USER_QUERY}}
</user_query>

Your rules for interaction are:
    - ...

As AcmeBot, you should handle situations along these guidelines:
    - ...
```

`{{USER_QUERY}}` is the placeholder for the question. She would fill it with the employee's text and write her own rules and scenarios beneath.